**How do I verify the Compliance API is actually on? Linked Console org, Enterprise Frontier Safeguards terms accepted.**

Two checks are available to a Claude Console organization that is linked to a Claude Enterprise parent and has Enterprise Frontier Safeguards.

In the browser, open the Claude Console's Compliance page at `platform.claude.com/data-controls/compliance`. The **Compliance API** toggle there appears locked in the on position.

From code, call the Admin API's Get Compliance Settings endpoint, using a Console Admin API key created after the terms were accepted. Read `state.type` in the response: the value `enabled` confirms that the Compliance API is on.